An inclusion proof in the Access Transparency transparency log (beta) shows that one event sits at its position under a checkpoint, the signed statement that Anthropic publishes each time the log grows. For a newly served event, `GET /inclusion` has a proof available once a checkpoint covering that position is published. This normally happens very shortly after the event appears on the Compliance API Activity Feed. A request made earlier gets `404`, and the client should wait briefly and try again.